**Q: Smartsheet connector for Claude: which tools for finding things and moving around workspaces?**

Five of the connector's tools cover this area. For finding content, the Smartsheet connector provides `search`. For navigation it provides `list_workspaces`, `browse_workspace` and `browse_folder`, and for making a new workspace it provides `create_workspace`:

```
search
list_workspaces
browse_workspace
browse_folder
create_workspace
```

Among these names, `browse_folder` is the one that deals with folders, while three of the others refer to workspaces. All five appear in the tool list on the connector's Claude marketplace page on claude.com.